**Unlinking a Slack account from a Claude account**

A member who wants Claude Tag's tokens for them revoked, and their Slack account unlinked from their Claude account, opens the Claude app's **Home** tab in Slack and selects **Disconnect**. Until they reconnect, their personal connectors and one-to-one direct messages with Claude won't work, although Claude still answers in channels. Past direct-message conversations, the notes from them, and channel work the member began remain stored and are deleted along with the workspace's data.